A help desk technician named Omar has rolled out a policy so that web pages from WSL projects stop running scripts when developers preview them in Claude Desktop. One developer says that pages picked from the project's file list still render.

The Code tab's file pane needs its own check after `disableRemotePreviewScripts` is set and Desktop is restarted. In an SSH or WSL session, select **Files** and open an HTML file from the file tree. With scripts off, the pane offers no **Preview** (an eye icon) for that file after a few seconds. A rendered page, or a **Preview** that is still offered, means scripts still run there.

Omar should then confirm that Desktop is v7.37095.0 or later, which the file pane requires, that the value is the JSON Boolean `true`, and that the key isn't placed on the remote machine or WSL distribution, where Desktop doesn't read it.